**`manifest_version` in the Plugins API**

`manifest_version` in the Claude Enterprise Plugins API is a plugin's declared `version` with one leading `v` or `V` removed, so `"v1.4.0"` reads `"1.4.0"`. It is `null` in these cases:

* What remains does not start with a digit, as with `"latest"`.
* The value has more than 64 characters.
* The value has characters other than ASCII letters, digits, `.`, `+`, and `-`.
* The plugin version's `version` was not recorded.

No upload is refused because of its `version`, and `manifest_version` is not unique.